**Letting the server clear old tool output**

Developers who want stale tool results dropped automatically do not have to count tokens or decide when to act in their own code. The Claude API can do both server-side while keeping each `tool_use` block correctly paired with its `tool_result`. It also allows chosen tools to be left untouched, which helps when an agent runs the memory tool alongside clearing. All of this comes from the `clear_tool_uses_20250919` context edit, listed under `edits` in `context_management` and used with the `context-management-2025-06-27` beta.